**Decision guide: leave the Idea stage, stay, or pivot**

This guide follows the exit criteria in Anthropic's Founder's Playbook for AI-native startups. The condition for leaving the Idea stage is problem-solution fit, meaning qualitative evidence, gathered before building and coming primarily from real human conversations, that you are solving a real problem for real people. You are ready when all three checks below get a yes.

**Check 1: Is the problem real and specific?**
A yes requires four answers: exactly who has the problem, how often it comes up for them, how severely it affects them, and what they do about it today. If you cannot name one of them, the check is not passed.

**Check 2: Does your solution address the actual problem?**
Measure the solution against the problem that validation revealed. The playbook notes that this is sometimes the problem you originally assumed, but not always.

**Check 3: Do you have enough signal to justify building?**
The bar is enough qualitative evidence that committing to an MVP (minimum viable product) is a reasoned decision instead of an act of faith.

**Reading the result**

- *Three yeses:* you are ready to leave the Idea stage.
- *Any no:* the exit condition is not yet met.
- *Three yeses, but you still want certainty:* the playbook says certainty never arrives at this stage and that waiting for it is a failure mode of its own.
- *Evidence that the idea needs revision:* when research and structured adversarial thinking surface such evidence, the playbook treats it as the signal to pivot. It recommends turning AI against your own idea to look for this, on the grounds that AI will pressure-test an idea as thoroughly as it validates one, which counters confirmation bias.